A cost controller has two worries about quotes: estimates for the same operation that disagree without anyone noticing, and prices built on old numbers.

The machining data part of the onboarding interview in Anthropic's Claude for Manufacturing plugin has a setting for each. The variance-flag threshold comes from the question "How far apart can two estimates of the same operation be before you want it flagged?" If she defers, a 15% default applies, and it is labelled as not plant-set so that it isn't taken for her plant's own rule.

The stale interval comes from "How old can a cost or an actual be before you'd stop trusting it?" and is recorded in days. Both belong to group 7 of the interview, and their fields and format are in `config-profile.md` under *Machining data*.